For a team dashboard, a site reliability engineer wants a success-or-failure line for each tool an agent uses, along with control of the job loop on his own machines.

The Anthropic TypeScript SDK (beta) lets him serve managed-agents sessions by driving the poller, which claims work items, and the session tool runner directly. Per-session calls also authenticate with the environment key, hence the second client.

```ts
const sessionClient = client.withOptions({ authToken: environmentKey });

for await (const work of client.beta.environments.work.poller({
  environmentId: process.env.ANTHROPIC_ENVIRONMENT_ID!,
  environmentKey,
})) {
  if (work.data.type !== 'session') continue;
  const ctx: AgentToolContext = { workdir: '/workspace', client, sessionId: work.data.id };
  for await (const call of sessionClient.beta.sessions.events.toolRunner(work.data.id, {
    tools: betaAgentToolset20260401(ctx),
  })) {
    console.log(`${call.name} -> ${call.isError ? 'error' : 'ok'}`);
  }
}
```

`betaAgentToolset20260401` and `AgentToolContext` come from the Node-only `@anthropic-ai/sdk/tools/agent-toolset/node`. The session tool runner sends no heartbeats for the work item. The toolset acts directly on the host, so he runs it in a container or similar isolation boundary.